An IT administrator at a regional bank gets a ticket from the credit team: they plan to use Claude for loan renewals next week and want to know what has to be on their machines. One analyst assumes that Claude Cowork alone will cover the whole job.

The credit memo workflow needs two add-ins installed: Claude for Excel and Claude for Word. The opening conversation in Claude Cowork handles the ratio analysis and policy check, but the later steps take place inside the Office files. Updates to the spread, the borrower's financial model, are made in Claude for Excel with the workbook open. The memo is drafted in Claude for Word from the memo template.

The team also needs the S&P Global connector enabled, listed in Claude as "S&P - Deterministic Retrieval".